`use std::io::Write;` is the import that accompanies live text output with the Claude API Rust SDK. It brings the `flush()` method into scope for standard output. For every text delta, which is a fragment of Claude's streamed text, the program runs `print!("{text}")` and then `std::io::stdout().flush()?`, so the fragment shows up as it arrives.

```rust
use std::io::Write;

let mut stream = client.messages().create_stream(params).accumulate().await?;
while let Some(event) = stream.try_next().await? {
    if let Some(text) = event.text_delta() {
        print!("{text}");
        std::io::stdout().flush()?;
    }
}
```